**Q: Once the Anthropic SDK loads a config profile, are my environment variables ignored completely?**

Only for the fields that the profile sets. A configuration profile is a named file of settings under `<config_dir>/configs/`, and once it is loaded, its explicit values stand. Environment variables fill whatever the profile omits.

Take the workspace for a Workload Identity Federation token. If the active profile contains this line, exporting `ANTHROPIC_WORKSPACE_ID` changes nothing:

```json
"workspace_id": "wrkspc_..."
```

Remove the line, and the SDK takes `workspace_id` from `ANTHROPIC_WORKSPACE_ID`. One caveat concerns whether the profile gets chosen at all: in the SDK's credential order, `ANTHROPIC_API_KEY` and `ANTHROPIC_AUTH_TOKEN` rank above profiles.